**We lean heavily on prompt caching. What happens to those savings when a refusal pushes the conversation to a different Claude model?**

The cache doesn't travel with the conversation. A prompt cache belongs to one model, so a retry after a refusal writes the conversation to the fallback model's cache.

Fallback credit exists to change that cost: it bills the part that was already cached at the cache read price instead. That read price differs by model. Claude Platform's server-side and client-side fallback apply the credit for you. If you write the retry in your own code, send the token from the refusal to redeem it. In all cases the retry remains a separate charge at the fallback model's prices.